Search results pile up in a news briefing tool that a solo developer is prototyping, and most are useless once Claude has read them. He wants them cleaned out automatically and has no interest yet in tuning thresholds.

Tool result clearing suits this stage. It is a strategy of context editing on the Claude API (beta) that removes the oldest tool results once the conversation passes a threshold. The smallest way to enable it is to name the strategy type, `clear_tool_uses_20250919`, and nothing more. Every other option then takes its default, including a `trigger` of 100,000 input tokens and a `keep` of 3 tool uses.

In the Python SDK, the call goes through `client.beta.messages.create` with the beta header in `betas`:

```python
response = client.beta.messages.create(
    model="claude-opus-5-6",
    max_tokens=4096,
    messages=[{"role": "user", "content": "Search for recent developments in AI"}],
    tools=[{"type": "web_search_20250305", "name": "web_search"}],
    betas=["context-management-2025-06-27"],
    context_management={"edits": [{"type": "clear_tool_uses_20250919"}]},
)
```